**Stopping an agent session from spending without limit**

A developer who wants an agent to stop making model requests after a fixed dollar amount can have the platform enforce that cap. In Claude Managed Agents (beta header `managed-agents-2026-04-01`), consumption is priced continuously at public list rates, producing a total known as list cost, and no further model requests are issued when that total meets the cap. The feature that does this is the session budget, which is optional. When sessions are started by a deployment, the budget given to the deployment applies to every one of them individually.